**Which location fields does a Claude citation have in C#?**

*I'm building footnotes and assumed every citation would give me a page number. My app sends a mix of text, PDFs and search results. What do I really get back?*

Page numbers come with PDF citations; the other kinds of source locate the passage differently. In the Anthropic C# SDK, the concrete type inside each entry of `TextBlock.Citations` depends on what was cited:

| Cited source | Type | Location properties |
|---|---|---|
| Plain text document | `CitationCharLocation` | `StartCharIndex`, `EndCharIndex` |
| PDF | `CitationPageLocation` | `StartPageNumber`, `EndPageNumber` |
| Custom content document | `CitationContentBlockLocation` | `StartBlockIndex`, `EndBlockIndex` |
| `search_result` block | `CitationsSearchResultLocation` | `Source` |

All four types expose `CitedText`, so each footnote can show the cited passage. For the location label, switch on `citation.Value` and format each type with its own properties.